Ten minutes before a meeting, a product manager remembers that an engineer drew a system diagram months ago. She can't recall where it is, she needs a quick summary of it, and she wants to leave a comment and share it with a new teammate.

All of these jobs fall under the skill named `lucid` in the Lucid plugin for Claude. It is meant for Lucidchart or Lucidspark tasks: searching or listing documents, fetching or summarizing content, creating or editing diagrams, exporting, sharing, commenting, and working with Lucid IDs and URLs.

She can ask Claude to search for the diagram, summarize what it shows, add her comment and share it. If the engineer sends her the document's URL or ID, she can give Claude that, since the skill also handles Lucid IDs and URLs.